The Remote MCP connector lists seven tools for time off and calendars in Remote's Claude marketplace entry: `get_employee_time_balance`, `get_timeoff_leave_policies_summary`, `list_employee_timeoffs`, `get_employee_timeoff`, `list_paid_timeoff_days`, `list_employee_holidays` and `get_work_calendar`. Remote MCP connects AI tools to Remote's global employment infrastructure, and time off is one of the areas that Remote's listing says it operates. These seven are among 24 tools named in total.